A localization manager schedules Zoom briefings for offices in Tokyo, Madrid and Berlin. Each briefing should be transcribed in the local language, and the configuration expects a number where she would write a language name.

Zoom RTMS identifies transcript languages by numeric IDs, passed in the `src_language` parameter. The media-types reference in the Zoom plugin for Claude lists these common ones out of the 36 supported languages:

| Language | ID |
|---|---|
| English | 9 |
| Chinese (Simplified) | 4 |
| Chinese (Traditional) | 5 |
| Japanese | 20 |
| Korean | 21 |
| Spanish | 28 |
| French (France) | 13 |
| German | 14 |

Her briefings need 20 for Japanese, 28 for Spanish and 14 for German. Simplified and Traditional Chinese have separate IDs, 4 and 5. To force the chosen language, she pairs the ID with `enable_lid: false`, which turns off Language Identification.